**Is there anywhere I can read the system prompt that Claude Opus 4.8 runs with on claude.ai? I always assumed Anthropic kept that secret.**

It's public. Claude Opus 4.8 uses a system prompt on claude.ai and in the Claude apps, and Anthropic publishes that prompt in the system prompts release notes of the Claude Platform documentation. The entry for Claude Opus 4.8 is here:

https://platform.claude.com/docs/en/release-notes/system-prompts/overview#claude-opus-4-8

The `#claude-opus-4-8` anchor at the end of the address takes you to that model's entry. Keep the scope in mind when you read it: the text is published as the prompt that Claude Opus 4.8 uses on claude.ai and the Claude apps.